Tomás manages a feature that suggests replies to support agents, and a landing page will advertise it. His team has no review framework of its own, so he wonders whether the ad copy and the automation will be examined.

The launch-review skill in Anthropic's product-legal plugin (claude-for-legal repository) uses a default 8-category framework when a team has none. Two categories address his question.

Category 7, Marketing claims, asks whether any claims need substantiation. It is auto-skipped if there is no marketing component.

Category 8, AI governance, asks whether the launch uses AI in any form, whether the use case is in the registry, whether an AIA is done and whether vendor AI terms were reviewed. It is auto-skipped if Step 2, the earlier check of what is launching, detected no AI component. That step treats words like "suggested" and "automated" as signs of AI.